**Why disclosure rules are checked for currency**

Disclosure regimes for marketing copy are updated frequently, according to Anthropic's claude-for-legal repository, so currency has to be verified. When copy contains influencer content, reviews, atypical results or auto-renewal terms, the instruction to Claude is to look up what is operative now in each applicable jurisdiction, counting platform policies and sector-specific rules, and to confirm it still stands. That instruction comes from marketing-claims-review, a skill in the product-legal plugin, which calls these fact patterns disclosure overlays.